Passing a JSON schema as a plain dict worked in several places on `anthropic` Python SDK 0.x, and all of those call sites need editing for 1.x. Three helpers now answer a dict with `TypeError`: `beta.messages.stream()`, `messages.stream()` and `messages.count_tokens()`. Three other places dropped the parameter altogether: batch params, `beta.messages.count_tokens()` and `beta.messages.create()`. The parameter in question is `output_format`, used for structured output from Claude. TypedDict values are affected just like dict literals, and both are rewritten as `output_config={"format": {...}}`.